**Q: Where do I get the biggest choice of Claude models if my app adjusts effort between turns?**

Four platform offerings tie for the longest list. They are the Claude API, Claude Models on Google Cloud (Anthropic managed), Claude Models on Google Cloud (Google managed) and Microsoft Foundry (hosted on Anthropic). Each supports per-message effort, the beta that changes the effort level through a `system` message in the Messages API, on the same ten models:

- Claude Fable 5.2 and Claude Fable 5.1
- Claude Mythos 5.2 and Claude Mythos 5.1
- Claude Opus 5.6, Claude Opus 5.5 and Claude Opus 5
- Claude Sonnet 5.6 and Claude Sonnet 5.5
- Claude Haiku 5.5

Requests need the `mid-conversation-output-config-2026-07-01` beta header. The remaining platforms list fewer models: eight on Claude Platform on AWS, six on `bedrock-runtime`, five on Azure-hosted Foundry and three on Amazon Bedrock.